A tooling lead at a game studio works over a slow connection, and fetching Claude Code add-ons from a git repository kept giving up after half a minute. His team also publishes packages to its own registry and wants everyone on the same release of each add-on.

Claude Code 2.1.51 covered both needs. It raised the plugin marketplace's default git timeout from 30s to 120s, so a slow git operation gets four times as long by default. If 120s still doesn't suit him, the timeout is configurable with `CLAUDE_CODE_PLUGIN_GIT_TIMEOUT_MS`, which the same release added.

For plugins installed from npm sources, version 2.1.51 added support for custom npm registries and for specific version pinning. The studio can install a plugin from its own registry and pin it to one specific version.